A newly hired head of security learns that engineers want AI agents connected to internal systems, and she asks who should own the enforcement of access limits. Boris Cherny of Anthropic put a similar question to Ramp in Office Hours: is it the security team's job, or is the design of such systems federated out?

Ramp CTO Rahul Sengottuvelu replied that the infrastructure had been built by the security team, which he called "the really exciting part," and that the team is very closely related to this work. He named what it did: it helped set up the network access policies and helped get the keys. Its members, he said, are also regular users of these agents. Ramp's example gives the new security head a model in which her team builds the infrastructure, helps with network policies and keys, and uses the agents itself.